A newly hired manager of a customer research team has been told that her group already uses Claude. She wonders whether there is one place to look for tools and services from other companies that would extend what the team can do with it.

That place is Claude Marketplace. Anthropic describes it as where teams find partner tools and services to get more from Claude. The listings are agents and products from partner companies. As of Anthropic's changelog entry of November 4, 2026, there were over 25 of them, and the newest additions spanned security, developer infrastructure, creative, and productivity work. A manager like her would browse Claude Marketplace to see which partner offerings, such as Glean or Asana in productivity, fit her team's work.